"Where do I write the code that passes a job from the lead to a helper?" asked a developer building a film-production scheduler. She had a lead agent, a location helper and a crew-availability helper, and was preparing a relay loop in her server.

With Claude Managed Agents (beta) there is no orchestration code to write. Once a roster is declared in the coordinator's `multiagent` field, the coordinator's thread receives two delegation tools automatically. `list_agents` shows it the roster. `send_to_agent` gives a member a task or sends it a message. The coordinator decides when to use them, and the client still creates one session and reads one stream.

Her effort belongs in two places. Each helper needs a clear `name` and `description`, because the coordinator chooses from those. The coordinator's `system` prompt should say what to hand off and to whom.